The manifest in social-content-engine, a skill in Anthropic's small-business plugin, lists the assets that the Canva designs need. The skill tells Claude to build it slot by slot, not one row per design, and to state explicitly any gap between a template's image slots and the photos in the brief. Claude waits for the owner's choice before generating. The skill's example message:

```
The "3-product carousel" template has 3 image slots. The brief gave me
1 photo. How should I fill the other 2?

1. Reuse the same photo across all 3 slots
2. I'll send you 2 more photos
3. Pick a single-image template
```